Under the beta `compact-2026-09-04`, on-demand compaction has an append-only form that summarizes earlier messages and leaves the thinking in the kept turns valid for preserved thinking, the feature that checks replayed thinking blocks against the preceding conversation. Five platforms have the form: the Claude API, Claude Platform on AWS, Google Cloud Vertex AI, Microsoft Foundry and Claude in Amazon Bedrock (`bedrock-mantle`). The set of supported models is not identical across them, so both the platform and the model have to be checked.